Release notes for an internal change at a camera-rental company say only that one workspace, home to its gear-advice bot on Claude Platform, will start using the company's own encryption key. The developer writing them believes the change touches nothing else.

The notes are missing a possible side effect. The change attaches a key under customer-managed encryption keys (CMEK), the optional feature in which Anthropic encrypts certain data at rest with a key the customer holds in its own cloud. Attaching a key can turn on a second feature, Access Transparency, and its scope can be one workspace or the whole organization.

Before the Organization Admin attaches the key, the developer should find out which scope would apply and tell the teams running other workspaces. The order matters, because the key can't be removed or replaced after it is attached.